Claude Managed Agents' reference custom tool loop, a TypeScript client pattern for the beta sessions API, works out the state of every tool call from the events of the session itself. On start it reads the session history. That design lets it reconnect when the event stream drops and carry on after the client process restarts. One consequence needs planning: a tool that was still running when the process died is run again, so each custom tool has to be safe to repeat.